**Q: My MCP server has a `convert_video` tool that turns an MP4 into a MOV and needs a path on the local machine. A user typed "convert biking.mp4 to mov format" and the tool received only the filename. Why?**

Without roots, Claude has no way to search the entire file system for where the file lives. The user knows that biking.mp4 is somewhere in their Movies folder, but Claude lacks that context, so it calls the tool with just the filename. Roots in the Model Context Protocol (MCP) solve this problem. They grant the server access to specific files and folders on the local machine, which gives Claude a set of directories where it can locate the file and get its full path.